Pod names pasted into a verification script keep going stale at a podcast network, whose episode-metadata MCP server is connected to Claude Enterprise through a Helm-installed MCP tunnel behind a forward proxy. The developer wants commands that need no pod names.

Both Helm verification commands select the tunnel's pods by label, with `-l app.kubernetes.io/component=gateway`. The first reports readiness, and the second searches the `tunnel-client` container's log for the connection result:

```bash
kubectl -n mcp-tunnel get pods -l app.kubernetes.io/component=gateway
kubectl -n mcp-tunnel logs -l app.kubernetes.io/component=gateway -c tunnel-client --prefix --tail=-1 |
  grep -E "relay authenticated|at capacity"
```

An install with another install name uses that name in place of `mcp-tunnel`. The result passes when each pod is `2/2` under `READY`, the `relay authenticated` lines (Anthropic accepted the connect token) list the route names, and nothing says `at capacity`.